**Q: What host does the Windsor.ai for Web Analytics plugin connect to?**

It connects to mcp.windsor.ai. The Windsor.ai for Web Analytics plugin in the Claude marketplace includes one connector, named Windsor Web Analytics, and the listing describes it with the line "Connects to mcp.windsor.ai". Setup is covered separately by the plugin's web-analytics-get-started skill, which handles signing in to the Windsor.ai web analytics MCP server and connecting or reconnecting data sources such as Google Analytics 4 and Google Search Console.